A pattern consistency audit is a design use case for Claude Cowork that takes about 10 minutes. In it, Claude looks through a product for every existing surface that already solves the design problem at hand, before the designer proposes a new pattern. The audit ends with a recommendation from Claude on which of the existing patterns to reuse and why.